**Platform support for `/desktop` in Claude Code**

The `/desktop` command, which moves a Claude Code CLI session into the Claude Desktop app, works on macOS, Windows, and Linux outside WSL. Two platforms have minimum versions. ARM64 Windows requires Claude Code v2.1.334 or later. Linux requires v2.1.335 or later along with a graphical desktop. On Linux, the command also isn't available in Docker, over SSH, or in a background session.